`ListAutoPaging` on `client.Beta.Organization.Users` is the Go SDK method for iterating over an Anthropic organization's members through the Claude Admin API. It takes a context and a params struct. On the value it returns, `Next()` advances the loop across pages, `Current()` yields the member at the present position, and `Err()` is checked after the loop for an error.

```go
users := client.Beta.Organization.Users.ListAutoPaging(ctx, anthropic.BetaOrganizationUserListParams{Limit: anthropic.Int(10)})
for users.Next() {
	user := users.Current() // ...
}
if err := users.Err(); err != nil { /* handle */ }
```